# Anatomy of two events: `event_start` and `event_delta`, field by field

When a client opts in to event deltas (beta) on a Claude Managed Agents stream, agent text is previewed through two event shapes. The first announces what is coming:

```json
{
  "type": "event_start",
  "event": {
    "type": "agent.message",
    "id": "sevt_01abc..."
  }
}
```

There are two `type` fields here. The outer one says this is an `event_start`, and the one nested in `event` names the kind of event being previewed. Beside it, `event.id` gives that upcoming event's identifier. One connection never announces the same `event_id` twice.

The second shape carries a fragment of text:

```json
{
  "type": "event_delta",
  "event_id": "sevt_01abc...",
  "delta": {
    "type": "content_delta",
    "index": 0,
    "content": {
      "type": "text",
      "text": "Here is the summary"
    }
  }
}
```

| Field | Meaning |
|---|---|
| `event_id` | The message this fragment extends |
| `delta.index` | The content block inside that message |
| `delta.content.text` | The text to append |

Because a fragment is addressed by message and by block, an accumulator uses `(event_id, delta.index)` as its key. An entry comes into being with the first delta for its index and grows with each later one.

The value `sevt_01abc...` recurs on purpose. It is the same in `event_start.event.id`, in every `event_delta.event_id`, and in the `id` of the buffered `agent.message`, the complete event emitted after the model request finishes. That buffered event is the final thing the connection sends for the identifier.

Two fields are absent from both examples. Persisted events have their own `id` and `processed_at`, but these preview events have neither. Their type names also stand outside the `{domain}.{action}` convention that names such as `agent.message` follow.